Twenty minutes into a vulnerability scan, site reliability engineer Jonas wants to know what is happening and where the output will end up. In the past he has watched long jobs by guessing from log files.

The Claude Security plugin for Claude Code shows its progress. When a scan starts in a terminal session, the plugin's live view opens with a live map of the code. The live view is on by default and needs Claude Code v2.1.292 or later. Jonas can also follow each stage in the terminal with this command:

```text
/workflows
```

The results are written to a timestamped directory, `CLAUDE-SECURITY-<timestamp>/`, in the folder where he started Claude Code. Since Jonas launched it at the root of his repository, he looks there for the report.